Not every Kubernetes cluster is ready for the egress gateway of self-hosted Claude Managed Agents, the proxy that carries sandbox traffic to the internet. An Azure Kubernetes Service (AKS) cluster first has to satisfy the AKS requirements for `gateway` mode. Where your own network policies permit cluster DNS, sandboxes must be left out of those policies. Finally, one DNS arrangement makes sandboxes fail their startup checks whenever they can reach it, so it must be disabled on sandbox nodes beforehand: node-level DNS.